**Why what Claude Tag retains limits who can use it**

Channel memory and session transcripts are retained by Claude Tag as it works in Slack. Because of that retention, some Claude organizations can't use the product, and admins will find no setting that removes the block; the account team handles questions about how the organization is configured. The organizations affected are those under a restricted compliance configuration, of which Zero Data Retention (ZDR) is one example.